**One attachment pattern for both environment types, with two platform exceptions**

Code that gives a cloud session persistent memory in Claude Managed Agents needs no different attachment step for a self-hosted session. Check the platform first, though: self-hosted sessions have no memory store support on Claude Platform on AWS or on Claude Models on Google Cloud (Anthropic managed). Where the beta feature is supported, any other resource type has to be left out of a self-hosted session's `resources` array, because those environments accept nothing except `memory_store` entries.